**Q: A colleague told me the browser features in Claude Cowork aren't an option for organizations, so we never looked into them. We're on an Enterprise plan. Was she right?**

She was mistaken. Browser use in Claude Cowork can be set up for Enterprise plans, and for Team plans as well. Cowork is where you collaborate with Claude on shared workspaces and long-running tasks, and it includes a built-in browser. Your Enterprise plan is one of the two organization plans for which browser use can be set up, so it is an option you can pursue.